**`/fork` and another account's session in the Claude Code VS Code panel**

`/fork` continues a session in a copy, which matters in the Claude Code panel for VS Code when the session belongs to another account. Version 2.1.359 (January 5, 2027) changed the panel so that, with telemetry or feature flags off, it refused to continue another account's session. In that situation `/fork` carries the work on in a copy of the session.